**Decision guide: does the Mixpanel plugin match your setup?**

A developer considering the Mixpanel plugin from the Claude marketplace can compare it with their situation by asking four questions.

**Which Mixpanel component will it be used with?** According to its marketplace listing, the plugin works with the mixpanel-headless SDK (a software development kit) or with the Mixpanel MCP (Model Context Protocol) server. A team that uses the SDK has one of the two named options, and so does a team that uses the MCP server.

**Who will use the skills?** The plugin's contents are described as Mixpanel skills meant for AI coding agents. If the work is to be carried out by such an agent, the team is in the audience that the listing describes.

**Does the task fall in a covered area?** Five areas are named: tracking implementation, lexicon, experiments, dashboards and analytics. An agent asked to implement Mixpanel tracking is working in the first of these, and one asked to work on a Mixpanel dashboard or experiment is likewise inside the stated scope.

**What label does the listing carry?** On its page at claude.com/marketplace/plugins/mixpanel, the Mixpanel plugin is marked "Anthropic verified", which a team can note when recording where the plugin came from.